**Decision guide: has the MVP stage ended?**

Anthropic's guide "The Founder's Playbook: Building an AI-Native Startup" says the minimum viable product (MVP) stage ends on genuine evidence of product-market fit (PMF), however finished the product feels. Moving to the Launch stage is a judgment that combines founder intuition with collected evidence. The questions below follow the guide's litmus tests and its advice on weak results.

**1. Would users miss the product?** Run the Sean Ellis test by asking active users, "How would you feel if you could no longer use this product?"
- More than 40% answer "very disappointed": the guide counts this as a meaningful PMF indicator.
- The share is 40% or less: that indicator has not been met.

**2. Who is doing the work of retention?** This is the effort test.
- Users stay only through frequent outreach, incentives, personal follow-up and heroic founder energy: the pattern is typical of the period before PMF.
- The product has started keeping users engaged on its own: the Playbook calls this move from pushing to pulling one of the clearest signals that something real has changed.

**3. Has the pattern lasted?** No single data point confirms PMF. The pattern must hold across multiple iteration cycles before a founder can definitively call it.

**4. What if the data does not support the product?** The guide describes this outcome as the system working, since the stage exists to reveal it before a founder over-invests in the wrong answer. Claude can help explore two options:
- Alternative customer segments, because the right audience is often already in the data but underweighted.
- An adjusted value proposition, through onboarding, messaging or core feature emphasis, which can potentially fix the problem without changing what was built.

Founders should remain open to a more fundamental change if the disconnect runs deep.